**Q: What's the smallest edit that lets the draft show up while the fake deploy is still going? I'm using the Python async tools tutorial for Claude Managed Agents.**

Change one number in the stand-in deploy function, from 2 seconds to 60:

```python
def run_deploy(tool_input: dict[str, object]) -> str:
    time.sleep(60)
    if "branch" not in tool_input:
        raise ValueError("branch is required")
    return "Deployed to staging."
```

At 2 seconds, the stand-in can finish before the agent has written the release note. A 60-second sleep gives the draft time to arrive ahead of the deploy result.

Run the program again with a new session. Create one for the same agent with async tools turned on, and put its ID, which starts with `sesn_`, in the `session_id` variable. Managed Agents is in beta, with the header `managed-agents-2026-04-01`.